**The Audible connector for Claude**

Among the connectors offered in the Claude marketplace is one named Audible. A connector is something a person adds to Claude so that Claude can work with an outside service, and in this case the service is Audible. The marketplace listing describes the connector in one line: "Ask for audiobook recommendations & preview audiobooks." An "Add to Claude" link on the listing is how a person adds it.

The connector serves two purposes. It supplies audiobook recommendations drawn from Audible, and it offers previews of audiobooks. The listing suggests asking by genre, by mood, by topic, or by "anything else that comes to mind." A request can therefore start from a familiar category, from a feeling the listener is after, from a subject of interest, or from some other idea entirely.

Under its Tools heading, the Audible listing names exactly one tool. That tool is called Recommend.

The listing also carries a regional note. People located outside the United States may find that results redirect them to their local marketplace. The same note says that audiobook availability varies by region, so a title offered in one region is not guaranteed to be offered in another.